A fast way to test a Zoom Meeting SDK integration in Unreal is to ask three questions. Do initialization and authentication succeed before the app tries to join or start a meeting? Does joining or starting finish once on the target platform, with no stale state? Do audio, video and share, the core media controls, react to the events they should? These are the quick probes of the Meeting SDK Unreal 5-Minute Preflight Runbook, found in the partner-built Zoom plugin of Anthropic's knowledge-work-plugins repository.